**Building a usage dashboard**

Kwame, a platform engineer, wants a dashboard that shows how much time his team actively spends in Claude Code, with breakdowns by terminal and language. So far he has relied on a monthly survey.

Claude Code's OpenTelemetry logging (often shortened to OTel) supplies this kind of data. Three releases shaped what he can chart:

- Version 1.0.8 (June 2, 2025) increased the default OTel interval from 1s to 5s.
- Version 1.0.28 (June 24, 2025) added the `terminal.type` and `language` attributes.
- Version 1.0.39 (July 3, 2025) added an Active Time metric.

Kwame uses Active Time for the time panel and the two attributes for his breakdowns. Machines below 1.0.39 lack the metric, and those below 1.0.28 lack the attributes too.